Some plugins in Claude Desktop on third-party (3P) can't update automatically unless the device has SSH set up for GitHub and can reach `github.com` on port 22. Claude Code has no update route other than SSH for them, and a plugin that it can't fetch remains at the installed version. The plugins concerned are those that a marketplace lists only by a GitHub `owner/repo` name.